**Two valid `content` forms for a turn-scoped system message**

A turn-scoped system message is a Claude Messages API `role: "system"` entry with `clear_at: "next_user_message"` (beta header `mid-conversation-system-clear-at-2026-08-21`). Its `content` is either a string or one or more `text` blocks:

```json
{ "role": "system", "clear_at": "next_user_message", "content": "Answer in French." }
```

```json
{ "role": "system", "clear_at": "next_user_message",
  "content": [{ "type": "text", "text": "Answer in French." }] }
```

Three things return a 400 error on such a message: `tool_addition` blocks, `tool_removal` blocks and `output_config`. Each of them goes in a separate `role: "system"` message that leaves `clear_at` out.